Claude 2, Claude 2.1 and Claude Sonnet 3 had their deprecation announced by Anthropic on January 21, 2025. That announcement came about two and a half months after an earlier lifecycle event on the Claude API: on November 6, 2024, the Claude 1 and Claude Instant models were retired. The deprecation of the Claude 1 models had been announced on September 4, 2024, ahead of their retirement.